**`tools/call`**

`tools/call` is the MCP request Claude sends when it uses a tool on an MCP server. Its `params` contain the tool's `name` and the `arguments` to pass. This message rolls three 20-sided dice with the `roll_dice` tool of the quickstart server, a JavaScript program built on the MCP TypeScript SDK:

```json
{"jsonrpc":"2.0","id":3,"method":"tools/call","params":{"name":"roll_dice","arguments":{"sides":20,"count":3}}}
```

The server replies with a server-sent event whose `data` line carries the `content` that the tool's handler returned. The rolls are random, so the numbers vary:

```text
event: message
data: {"result":{"content":[{"type":"text","text":"Rolled 3d20: [16, 10, 20] total=46"}]},"jsonrpc":"2.0","id":3}
```